**I've got one big `try/except` around my whole agent loop. Isn't that enough error handling for Claude's tool calls?**

Not with async tools on the Claude Messages API, where slow calls finish in the background. By the time a tool's code runs, the loop is holding Claude's current response and any late results collected for it, and neither is in `messages` yet. An exception that escapes loses both. Catch it per call instead, in Python:

```python
try:
    first_results.append(first_result(call.name, call.id, call.input))
except Exception as error:
    first_results.append({"type": "tool_result", "tool_use_id": call.id,
                          "content": f"{type(error).__name__}: {error}", "status": "failed"})
```

Here `first_result` is your function that runs a quick tool or starts a slow one. The failing call gets a `failed` result under its own `tool_use_id`, and the loop continues.